A routing prompt of 800 tokens never got cached on Claude Haiku 4.5, even when the request asked for caching, because that model required at least 4,096 tokens. Sent to Claude Haiku 5.5, a prompt of 800 tokens clears the bar, which now sits at 512 tokens. No edit is needed as long as the prompt already sets `cache_control`. The threshold that moved is the minimum cacheable prompt length, and prompts under 512 tokens remain below it.